# Five mistaken assumptions about the Message Batches API

The Message Batches API processes many Messages requests asynchronously. Each belief below is wrong, and the correction follows it.

**"Canceling takes effect at once."** The batch first enters a `processing_status` of `canceling`. Cancellation is final only when the status becomes `ended`. In the Python SDK, call `client.messages.batches.retrieve` periodically until that happens, exactly as when waiting for an ordinary batch to finish.

**"With `cache_control` set, every request after the first hits the cache."** Prompt caching in batches is best-effort. Users typically see hit rates anywhere from 30 percent to 98 percent, and traffic patterns determine where a workload lands.

**"Batches are for plain text, and server tools need the synchronous API."** Every server tool is usable in a batch request: tool search, advisor, MCP connectors, code execution, web fetch, and web search. The batch worker drives them with the same server-side agentic loop that the synchronous Messages API uses.

**"A tool-using turn pauses at the same point in both modes."** The loop signals an unfinished turn with `stop_reason: "pause_turn"`. A batch request can run more iterations before reaching that point than a synchronous request can, since it has no open connection to maintain. It can still pause.

**"My code has to back off and retry web searches in a large batch."** The batch worker applies its own per-organization throttle to `web_search`, which protects the organization's web-search rate limit from highly concurrent batch work. Throttled requests are retried automatically. The visible effect is that very large web-search batches might need more time to complete.